**Which host serves List Agent Versions on Amazon Bedrock?**

*Question:* I've got the path for listing my Managed Agents agent's versions on Bedrock, but what hostname goes in front of it? One global address, I assume?

*Answer:* The host in Anthropic's example request is regional: the AWS Region is part of the hostname. For the beta List Agent Versions endpoint on Amazon Bedrock, the full URL is:

```
https://bedrock.$AWS_REGION.amazonaws.com/anthropic/v1/agents/$AGENT_ID/versions
```

Two shell variables appear in it. `$AWS_REGION` holds your AWS Region and completes the host `bedrock.$AWS_REGION.amazonaws.com`. `$AGENT_ID` holds the ID of the agent whose versions you are listing. The example uses `$AWS_REGION` once more in its SigV4 signing option, `--aws-sigv4 "aws:amz:$AWS_REGION:bedrock"`.